**`customUrl` retries in Claude Desktop**

The `customUrl` setting names the search server used by the built-in `websearch` server in Claude Desktop on third-party (3P) when `provider` is `custom`. From Claude Desktop 20.10192.0 onward, the app can resend a search to that address up to two more times within 30 seconds. A resend can happen when the server fails to answer in time (it has 15 seconds) or when it replies with `429` or a 5xx status.